**Which Claude models do the refusal and fallback billing rules cover? I need the IDs.**

Claude Platform's refusals and fallback pricing, which determines whether a declined request is billed and what a retry on another model adds, lists twelve supported models:

- Fable: `claude-fable-5-2`, `claude-fable-5-1`, `claude-fable-5`
- Mythos: `claude-mythos-5-2`, `claude-mythos-5-1`, `claude-mythos-5`
- Opus: `claude-opus-5-6`, `claude-opus-5-5`, `claude-opus-5`
- Sonnet: `claude-sonnet-5-6`, `claude-sonnet-5-5`
- Haiku: `claude-haiku-5-5`

For any of them, a billed refusal is charged like an ordinary request at that model's own prices, since refusals and fallback have no separate fee.